Between 70 and 80% of AI's value at Cox Communications was expected to come from effectiveness rather than efficiency. The logic rests on margins: because the company's services are high-margin, growth in volume and revenue, if achieved, would far outweigh savings on cost, and so the goals sought were demand generation and sales conversion. This was the stated expectation of Cox president Mark Greatrex, given to Anthropic in a Q&A published on June 25, 2026.